The readiness date on an entry in the Model Context Protocol (MCP) SEP review queue helps set review order, with older dates going first after review category and roadmap alignment. SEP-3398, accepted 2026-10-14, defines when that date changes. A proposal returned for substantive revision receives a new readiness date at resubmission. A ready proposal that was deferred solely because the agenda had no time left for it retains its original date.